# Comparison: calling List Workspaces on three platforms

List Workspaces is a `GET` request that returns an organization's Workspaces page by page. The URL ends in `/v1/organizations/workspaces` everywhere, while the host and the credentials differ by platform. All three calls below send `anthropic-version: 2026-10-21`, a header that this endpoint treats as optional.

**Claude API.** The host is `api.anthropic.com`, and the API key travels as a bearer token.

```bash
curl https://api.anthropic.com/v1/organizations/workspaces \
    -H 'anthropic-version: 2026-10-21' \
    -H "Authorization: Bearer $ANTHROPIC_API_KEY"
```

**Claude Platform on AWS.** The region is part of the hostname, and curl signs the request with AWS SigV4 for the service name `aws-external-anthropic`. A session token and a Workspace ID go in headers.

```bash
curl https://aws-external-anthropic.$AWS_REGION.api.aws/v1/organizations/workspaces \
    -H 'anthropic-version: 2026-10-21' \
    --aws-sigv4 "aws:amz:$AWS_REGION:aws-external-anthropic" \
    --user "$AWS_ACCESS_KEY_ID:$AWS_SECRET_ACCESS_KEY" \
    -H "x-amz-security-token: $AWS_SESSION_TOKEN" \
    -H "anthropic-workspace-id: $ANTHROPIC_AWS_WORKSPACE_ID"
```

**Google Cloud, Anthropic managed.** The host is `claude.googleapis.com`, the project name and `locations/global/claudeOrganization/invoke` precede the endpoint path, and the bearer token comes from gcloud.

```bash
curl https://claude.googleapis.com/v1/projects/$ANTHROPIC_GOOGLE_CLOUD_PROJECT/locations/global/claudeOrganization/invoke/v1/organizations/workspaces \
    -H 'anthropic-version: 2026-10-21' \
    -H "Authorization: Bearer $(gcloud auth application-default print-access-token)"
```

Two of the three calls use an `Authorization: Bearer` header, with different token sources: `$ANTHROPIC_API_KEY` on the Claude API and a gcloud application-default access token on Google Cloud. The AWS call is the one that uses `--aws-sigv4` and `--user` in place of a bearer token, and the only one that sends `anthropic-workspace-id`.